**Q: Our IP allowlist response has `admin_access` set to `any_address`. Does that mean our admins' API keys work from anywhere?**

No. `admin_access` does not exempt API keys from the allowlist. It appears inside `enforcement` when enforcement is `enabled` in the response of the beta Claude API endpoint `GET /v1/organizations/ip_allowlist`, and it concerns only the allowlist's settings page, where that page is available.

It has two values. With `type: "any_address"`, people who manage the list may open its settings page from any address. With `type: "listed_addresses_only"`, they must open the page from an address on the list. So your `any_address` value lets list managers reach that page from outside the allowed ranges, while their API keys remain subject to the enforced list.